Priya, a survey analyst, sent 200 free-text answers to Claude as one bulk job and built a progress bar from the tallies. An hour in, the bar still shows nothing finished, and she suspects the job has stalled.

The tallies are behaving as designed. A Message Batch in the Claude API, created with `POST /v1/messages/batches`, includes a `request_counts` object with five keys: `processing`, `succeeded`, `errored`, `canceled` and `expired`. Every request starts as `processing` and moves to another status only once processing of the entire batch ends. The values always add up to the total number of requests.

A progress bar built on `succeeded` therefore cannot climb gradually. Priya should watch `processing_status` for `"ended"` and read the final counts then. Batches can take up to 24 hours to complete.